`BetaManagedAgentsBashToolConfigParams.Type` in Go SDK v2 and `BetaManagedAgentsGlobToolConfigParams.Type` in C# SDK v13 are both optional fields of beta Claude API types, and both still have an enum. They illustrate the boundary of a change in the SDKs for API version `2026-10-21`: a field that can hold only one value loses its single-member enum and turns into a constant only when that field is required. An optional field is outside the change.